**Why Claude cannot interleave citations into schema-bound JSON**

A cited Claude response weaves citation blocks in among its text output, which a response held to a strict JSON schema has no way to accommodate. The Claude API therefore rejects the combination with a 400 error. One `search_result` or `document` block with citations turned on is enough to trigger the rejection if the request also asks for structured outputs. The parameter that conflicts is `output_config.format`, and its deprecated form `output_format` fails in the same way.